**After running `/claude-api build-eval`, I found a `.claude/hillclimb/` folder in my repo. What's in it, and what am I supposed to open?**

That's where the workflow puts the pilot, the handful of cases graded so that you can review the grading method. For a given flow, the pilot cases are written to the `baseline/` directory:

```
.claude/hillclimb/<flow>/baseline/
    results.jsonl
    traces/<id>_rep0.json
```

The cases appear as rows in `results.jsonl`, each with a trace file under `traces/`. The report builder is then run on the flow directory and produces `report.html`. That HTML report is what you open: the pilot is reviewed there, and a summary in chat doesn't replace it.